Clearing the stored copy of an organization's Enterprise Admin Console settings from a developer's computer, for example when the developer leaves, happens through Claude Code's sign-out. That sign-out reaches beyond the organization: every account is signed out, and the saved logins for MCP servers and the secrets for plugins are removed with it. The developer triggers all of this with one terminal command, `claude auth logout`.